The Zoom Video SDK UI Toolkit, a pre-built video interface library for the web, is described as framework agnostic by the `ui-toolkit/web` skill in the partner-built Zoom plugin for Claude. The skill says that it works with React, Vue, Angular, Next.js and vanilla JS. It also calls the toolkit customizable, since developers choose which features to enable and can customize themes. Chat, screen share, settings and virtual backgrounds are listed as built-in features.